A DevOps engineer suspects that something in her Claude Code setup is burning tokens, but she doesn't know what counts as unusual. She would like concrete thresholds rather than a hunch.

The session-report skill, in Anthropic's anthropics/claude-plugins-official repository, gives Claude a list of patterns to look for when it writes the findings in a usage report:

- A project or skill consumes a disproportionate share of tokens.
- The cache-hit rate is below 85%.
- A single prompt accounts for more than 2% of total tokens.
- A subagent type averages more than 1M tokens per call.
- Cache breaks cluster together.

The total used for percentages is `overall.input_tokens.total + overall.output_tokens`, taken from the JSON of the skill's analyzer. Claude writes 3–5 one-line findings into the report's `<!-- AGENT: anomalies -->` block, which is where the engineer would see patterns like these.